Setting `CMA_SANDBOX_WORKSPACE_KEEP=0` disables idle cleanup, yet it won't protect every session's files when you move a rolled-back Docker Compose deployment of self-hosted Claude Managed Agents forward again. If a session was lost in a database restore, or was archived or deleted, the upgrade itself deletes that session's volume. To keep those files, copy the affected session volumes while the deployment is still on the rolled-back release.